Part A3 of the `binder-gauntlet` skill is titled "controls through the identical protocol". Section 1 of the Binder Gauntlet back-tests page (`binder-gauntlet/backtests.md` in `anthropics/life-sciences`) is that Part A3 carried out at a larger scale than a single design session would afford: known binders and non-binders of PD-L1 were put through the same structure-prediction screen. One A3 item is left out of the page, namely a decoy target belonging to PD-L1's fold class.